**Which header and prefix does tagging code need?**

Any URL that begins with `https://api.anthropic.com/v1/organizations/apps` and continues with `/project_tag_keys` or `/projects/{claude_project_id}/tags` belongs to the part of the Claude Admin API that manages project tags. Because this feature is still in beta, it goes with a dated beta header, and that header's value is `ce-project-tags-2026-10-09`. No project tag endpoint sits outside the `/v1/organizations/apps` prefix.